**Decision guide: does the Project Artifact plugin fit your project?**

Project Artifact is a plugin that generates a tabbed project status page and publishes it on claude.ai. These questions help in judging the fit.

**What kind of work are you tracking?** The plugin is designed for migrations, launches, and research efforts, and more broadly for any initiative that has multiple workstreams tracked over time.

**Does its structure match what you need to report?** The page gives you an overview with success criteria, a workstream sequence view, and a persistent "next steps" strip. Tabs for background, plan, risks and open questions, and decisions/FAQ are optional, and each appears only when its content is substantive. A project with no substantive decisions to record gets no decisions tab.

**Can you log in to claude.ai?** This is a requirement. The plugin depends on the built-in Artifact tool, and that tool needs a claude.ai login.

**Is the project on GitHub?** If so, the gh CLI, GitHub's command-line tool, is recommended, although it remains optional.

**Is the work driven by pull requests (PRs)?** For PR-driven software projects, the plugin automatically orders the PRs to show their dependencies. It also uses the gh CLI to pull in live PR status, continuous integration (CI) check results, and unresolved review threads.